**We carry two workarounds from our extended thinking days: one keeps a thinking block at the front of the last assistant turn, the other blocks forced tool calls. Are both dead code under adaptive thinking?**

The first can be removed; the second needs a check. In the Claude API, extended thinking (`thinking.type` of `"enabled"` with `budget_tokens`) requires the final assistant turn to start with a thinking block. Adaptive thinking (`thinking.type` of `"adaptive"`) lets that turn start with any block.

Forced tool use is less uniform. It returns an error under extended thinking, while under adaptive thinking the behavior depends on the model. Confirm how your specific model, whether Claude Sonnet 4.6, Claude Opus 5.6 or another, handles forced tool use before you lift that guard.